A maintainer wants his bug-fixing agent to follow different instructions and perhaps run on another model. He worries that redoing the setup will force him to sign in to the error tracker again.

In the sentry-autofix quickstart from anthropics/claude-quickstarts, the Claude Managed Agents agent is defined in `agents/issue-fixer/agent.yaml`. To change its model, prompt, or tools, he edits that file and re-runs the setup script:

```bash
./agents/setup.sh
```

The script uses `ant apply`, an `ant` CLI command, which updates what changed and records the IDs in `claude-lock.json`. The app reads that lockfile. His worry doesn't apply, because a re-run keeps the Sentry credential that the Anthropic vault already has.